**I teach first grade, and fill-in-the-blank lines on generated worksheets are always way too short for my kids' handwriting. Does the k12-lesson-plan-creation skill say anything about how long those blanks should be?**

It does. Anthropic's `k12-lesson-plan-creation` skill, in its guide for printable pages (`claude-artifact.md`), tells Claude that a blank within a sentence is writing space for students, not a placeholder. The blank should be as long as the words that go there. The working measures are about 2 inches for one word and the rest of the line for a phrase. For younger students, such as your first graders, the guide says to make the blanks longer than that.